Zero CloudWatch log entries for "deploy", "ssm" or "apiUrl" showed that a coding agent had never polled the deployment status stored as SSM deploy-state. The same runs left `VITE_API_URL` unset, so the generated frontend fell back to localStorage. Missing build steps also made the deploy-infrastructure workflow fail 3 times until commit `4a8867c` repaired it. All three findings concern issues #17 and #22 and appear in the CLAUDE.md of Anthropic's now-archived riv2025-long-horizon-coding-agent-demo, which named `us.anthropic.claude-opus-4-6-v1` as its configured model as of 2026-02-26.